After each redeploy of a veterinary clinic's booking backend, an occasional appointment lookup is never answered. The recovery code reads the newest idle event of the agent's session, answers whatever that event lists, and ignores older tool calls.

The shortcut fails in a Claude Managed Agents session with async tools, a beta feature that uses the header `managed-agents-2026-04-01`. A call can wait on the client while its thread is `running`, so the latest idle event might not list it. The unanswered lookups were made during such a stretch.

On reconnect, the backend follows the usual procedure for reconnecting without missing events, but it doesn't skip the tool calls in the history. It lists the threads, reads each thread's events from the start, and works out which calls still lack an answer.